**Why Remote Control or `/schedule` may be unavailable in Claude Code**

A user who is logged in to Claude.ai may still find Remote Control, `/schedule`, claude.ai MCP connectors and notification preferences turned off in Claude Code. From release 2.1.139 onward, all four are disabled whenever one of these is set:

```
ANTHROPIC_API_KEY
apiKeyHelper
ANTHROPIC_AUTH_TOKEN
```

The Claude.ai login does not override that condition. To use the four features, the user unsets the API key.